`accept_changes.py`, a LibreOffice-based script in Anthropic's docx skill, produces a clean copy of a Word file with all tracked changes accepted:

```bash
python scripts/accept_changes.py in.docx out.docx
```

It joins deleted paragraphs correctly, except when one is followed by an empty spacer paragraph. `pandoc --track-changes=accept` never joins them. When either tool fails, it strips the deleted text but leaves the emptied paragraph, which reads as a stray empty bullet if it was auto-numbered. Word removes such a paragraph, so the bullet is an artifact of that view and not a document defect. Paragraph deletions should be checked in the XML.